**What a warehouse table's write-up should answer**

Where a table lives, what it holds and when to use it, how its rows are uniquely identified, how often its data refreshes, and how it joins to other tables: a company-specific data skill should record each of these, under the labels Location (the full table path), Description, Primary Key, Update Frequency and Relationships. Key Columns and Sample Queries bring the total to seven fields. This is the table documentation list in the Reference File Standards of data-context-extractor, a skill in the data plugin of Anthropic's anthropics/knowledge-work-plugins repository.